**Why would listing my other plugin versions tell me anything about the one stuck on `scan_unavailable`?**

The other versions act as a control. In the Plugins API, `scan_unavailable` means either that this version's scan could not run or that results are unavailable at the moment. In the second case every scanned version in the response shows it, even one whose scan is `completed`.

Reread the version after a few minutes, and if nothing changed, list the plugin's versions. Act on any different result for your version. If another scanned version in the list does not read `scan_unavailable`, your scan could not run, so get a new scan. Otherwise, don't upload, and start over from the reread. With the `ce-plugins-2026-09-01` beta, the value uses hyphens.